"Do I need two agents?" asks a developer at a translation agency. One would use the platform's ready-made tools, and the other would look up terms in the agency's glossary.

A single agent is enough. In Claude Managed Agents, the `tools` array accepts the built-in toolset, `agent_toolset_20260401`, beside any `type: "custom"` entries. In TypeScript:

```typescript
const agent = await client.beta.agents.create({
  name: "Localization Assistant",
  model: "claude-opus-5-6",
  tools: [
    {
      type: "agent_toolset_20260401",
      default_config: { enabled: true, permission_policy: { type: "auto" } },
      configs: [
        { name: "web_fetch", enabled: false },
        { name: "web_search", enabled: false },
      ],
    },
    {
      type: "custom",
      name: "lookup_term",
      description: "Look up a term in the glossary",
      input_schema: {
        type: "object",
        properties: { term: { type: "string", description: "Term to look up" } },
        required: ["term"],
      },
      permission_policy: { type: "auto" },
    },
  ],
});
```

The `configs` list turns both web tools off, since this job doesn't need the web. Under the `auto` permission policy a call can pause for approval. Answer `deny` when nobody is watching the run, and never answer `allow` to every paused call.